**Forum answer: "I copied my create call to write the update, and now I'm lost"**

> I use the Anthropic Java SDK with Claude Managed Agents. Adding an MCP OAuth credential to a vault works. To swap in refreshed tokens I duplicated that code and renamed `create` to `update`. What else has to change?

Three things change, and all the calls stay under the beta path `client.beta().vaults().credentials()`.

First, the leading argument. Your `create` call passed `vault.id()` there. `update` expects the credential's ID in that position, meaning the `id()` of the object you got back from `create`. The vault (the container holding your MCP credentials) is still identified, through `.vaultId(...)` on the params builder.

Second, the classes. Updates have their own set, and they share a package with the create-side classes. The timestamp type comes from the JDK:

```java
import com.anthropic.models.beta.vaults.credentials.BetaManagedAgentsMcpOAuthRefreshUpdateParams;
import com.anthropic.models.beta.vaults.credentials.BetaManagedAgentsMcpOAuthUpdateParams;
import com.anthropic.models.beta.vaults.credentials.CredentialUpdateParams;
import java.time.OffsetDateTime;
```

`VaultCreateParams`, if the same file uses it, is imported from the parent package `com.anthropic.models.beta.vaults`.

Third, the refresh token has its own builder. Building from the innermost object outward makes the nesting easy to see:

```java
var refresh = BetaManagedAgentsMcpOAuthRefreshUpdateParams.builder()
    .refreshToken("xoxe-1-new-...")
    .build();

var auth = BetaManagedAgentsMcpOAuthUpdateParams.builder()
    .accessToken("xoxp-new-...")
    .expiresAt(OffsetDateTime.parse("2026-05-15T00:00:00Z"))
    .refresh(refresh)
    .build();

client.beta().vaults().credentials().update(credential.id(),
    CredentialUpdateParams.builder()
        .vaultId(vault.id())
        .auth(auth)
        .build());
```

`refresh` feeds `auth`, and `auth` feeds `CredentialUpdateParams`. Run this whenever the stored credential needs new tokens, for example right after your application has refreshed them.